**What happens after consenting in the browser**

Once a user has signed in and given consent on the authorization page, an authorization code travels back by redirect from the authorization server to a callback URL. That code gets traded for tokens, which are saved, and the connect attempt that the MCP server originally refused is tried again. This sequence closes the OAuth flow of the MCP Inspector, which opened the authorization URL in the first place and owns the callback URL that receives the code.